**Learning that an EFS feature was switched to inactive**

When one of a customer's Enterprise Frontier Safeguards (EFS) features becomes `inactive`, a platform with a subscribed webhook endpoint on Claude Platform is notified. The same notification goes out in other situations too, including when Anthropic approves the customer, when Anthropic withdraws its approval, and after the platform itself ends EFS for that customer. It reports only that the status might be different, and certain changes, like a move to `pending` after marking, trigger none. The event type is `user_profile.program_status_updated`.